`references/interview.md`, the interview reference of Anthropic's launch-your-agent skill for Claude Code, sets the order in which a Claude Managed Agents build proceeds. Its heading for that order is "v0 first, upgrades after", where v0 is the first working version of the founder's agent. The six steps are a light open and interview, staging, the launch of v0, work done while v0 runs, grading and iteration, and a last step called "make it theirs".